**Funny thing: my Claude Code mod's toasts stop showing whenever a certain pane is open. The debug log says the `$.ui.toast` call ran. Is the pane blocking them somehow?**

Probably, yes. A pane can hold toasts: if `holdToasts` was passed to `$.ui.open` when the currently showing pane was opened, your toast doesn't appear. It makes no difference whether your mod or a different mod opened that pane. Closing the pane ends the hold. If the pane belongs to your mod and is meant to stay open, delete `holdToasts` from its `$.ui.open` call, then open the pane again.